**Replacing or keeping a user profile's access type**

A Claude API user profile, which records an end-user or other entity that a platform serves, has a stored access type; an example profile shows the value `"application"`. Keeping the current one during an update takes no action beyond leaving the field out of the body. Replacing it means sending a value in the body of `POST /v1/user_profiles/{user_profile_id}`. The field in question is `access_type`, an optional parameter typed as `UserProfileAccessType` or null.